The Project Artifact plugin marks progress on its project status page with status pills. There are four labels for these pills: done, now, next and warn. Their purpose is to give readers an at-a-glance view of how the project is progressing. The page that carries them is a tabbed status page published as a claude.ai artifact.